**The "New permissions required" prompt**

"New permissions required" is a prompt in Claude in Chrome that appears when you navigate to a website on which Claude requires approval for every action. It can show up in the extension side panel, in Claude Cowork, or in Claude Code. Through it, Claude asks for permission before accessing the page or taking any action. Claude in Chrome is available on Pro, Max, Ultra, Team, and Enterprise plans.